A sales manager uses a connector in Claude. At home, its tool results appear in the chat as a panel she can click around in, yet on the office network that panel never shows up. She wants to tell her IT team precisely what is missing.

What she sees at home is an interactive widget. Claude Desktop and claude.ai render some tool results this way inside a conversation, and the MCP Apps that certain connectors provide are one example. The widgets are not served from `claude.ai`. They load from generated subdomains of a different domain, `claudemcpcontent.com`. Her ticket should therefore ask IT to allow `*.claudemcpcontent.com` with the wildcard kept. While that domain is blocked, the rest of Claude Desktop or claude.ai continues to work, and only these widgets fail to load.